Claude Cowork on the desktop runs in the Claude desktop app, and using it requires a paid Claude plan. Setup takes three steps: install the app from claude.com/download, open it, and sign in. The desktop app is the place where Claude can work directly with files on the computer. The Help Center article "Get started with Claude Cowork" covers setup step by step.